With one payment made and three to go, an independent electrician needs to turn a yearly tax estimate into the amount of his next payment. The tax-season-organizer skill in Anthropic's Small Business plugin lays out the arithmetic in its quarterly estimate example.

Total estimated annual liability is self-employment (SE) tax plus federal income tax. The next quarterly payment is that total minus payments already made, divided by the number of remaining quarters, which is 3 when estimating Q2. The example's figures for its made-up sole proprietor are:

```
SE tax + federal = USD 20,064 + USD 29,033 = USD 49,097
Payments made (Q1):    −USD 2,000
Remaining:              USD 47,097 ÷ 3 remaining quarters = USD 15,699 per quarter
```

The summary rounds the result to about USD 15,700. It covers no state taxes and is labeled "Not tax advice".